`export ANTHROPIC_WEBHOOK_SIGNING_KEY="whsec_..."` puts the webhook signing key on the host that runs a webhook handler for self-hosted Claude Managed Agents workers (beta). The handler verifies incoming payloads with it. That export is one of four prerequisites. The host also needs the environment ID, the environment key, and a working directory that already exists and that the handler's user can write to. The examples use `/workspace`. On macOS, where the read-only root volume blocks creating `/workspace`, create `~/workspace` and pass its full path, because the SDK doesn't expand `~`.

```bash
export ANTHROPIC_WEBHOOK_SIGNING_KEY="whsec_..."
```